**First time using the advisor tool. My main model is `claude-fable-5-2`. What do I put for the advisor's `model`?**

Use `claude-fable-5-2` or `claude-mythos-5-2`. In the advisor tool, which is in beta, the main model is called the executor, and its advisor must be at least as capable as it is. Those two IDs are the only valid advisors for a Claude Fable 5.2 executor, and the same holds for a Claude Mythos 5.2 executor.

An older example that names Claude Fable 5.1 or Claude Mythos 5.1 as the advisor returns a 400 error with these executors. If you correct the value in an existing app, do it in new conversations, because changing the advisor's `model` is an edit to `tools` and can fail the prefix check.